With Claude Haiku 4.5, the five USD rates per million tokens (MTok) run as follows. Base input is $1 / MTok. Writing a prompt prefix to the 5-minute prompt cache is $1.25 / MTok, and writing it to the 1-hour prompt cache is $2 / MTok. Cache hits and refreshes, which read the prefix back and refresh it, are $0.10 / MTok, the standard 0.1x of base input. Output is $5 / MTok.